# An agent file for `ant apply`, annotated entry by entry

The file below, `agents/reviewer.md`, declares a Claude API agent for `ant apply` (`ant` CLI 1.30.0 or later). The frontmatter is the configuration and the prose is the system prompt.

```markdown
---
name: Code reviewer
model: claude-opus-5-6
tools:
  - type: agent_toolset_20260401
  - ./tools/*.json
skills:
  - ../skills/*
  - {type: anthropic, skill_id: xlsx}
---

You review pull requests for correctness, security, and readability.
```

**`./tools/*.json`** names files whose contents are inserted at this position in the list, next to the inline toolset entry. Each YAML or JSON file holds one tool or a list. For example, `agents/tools/get_ci_status.json` has `"type": "custom"`, a `name`, a `description` and an `input_schema`. The subdirectory is needed because `ant apply` refuses to insert a file that it would also read as an agent.

**`../skills/*`** is also a glob, but it produces references: one for each skill that matches. Other matches, such as a README, are skipped. If either glob matches nothing, that is an error.

**Versions.** A skill or agent referenced by path is pinned to the version that was just applied. Editing a skill therefore updates this reviewer in the same run.

**`{type: anthropic, skill_id: xlsx}`** is neither a path nor an ID, so it goes to the API as written. For a resource that these files don't manage, an ID (`skill_...`, `agent_...`) serves as the reference.

**Not shown: a GitHub URL.** An entry shaped like `https://github.com/<owner>/<repo>/tree/<branch>/<dir>` makes `ant apply` download that directory and upload it as a skill. A directory in Anthropic's open-source `anthropics/skills` repository is one option. The skill stays at the resolved commit until a run with `--upgrade`, and a private repository needs `GITHUB_TOKEN`.